At a game studio, every new hire who wants Claude Code receives a cloud credential pasted into a chat message. The IT manager has lost track of how many laptops hold a copy, and he wants the secret kept in one place that his team controls.

Claude apps gateway changes who holds what. It is a self-hosted service between Claude Code clients and the model provider. The upstream API key or cloud credential, meaning the secret that authenticates to the provider, lives only in the organization's infrastructure. Developers hold neither API keys nor cloud credentials. They authenticate with corporate single sign-on (SSO) through the company's identity provider and receive short-lived bearer tokens.

The manager gives the credential to the gateway, connects the gateway to the studio's OpenID Connect (OIDC) identity provider, and stops handing out keys. SAML and LDAP aren't supported.